A data engineer named Aiko joins a new team, runs `/login` in Claude Code, picks the Anthropic Console account, and chooses the option labeled as recommended. The sign-in fails with this message:

```text
This organization doesn't allow signing in without an API key. Use an API key, or ask an admin.
```

Her Claude Console organization has turned off sign-ins without an API key. In such an organization, **Sign in with your Console account** fails, and the message above may appear when it does. Aiko runs `/login` again and chooses **Create an API key**, which makes Claude Code create a Console API key and store it with her other credentials. A colleague working in VS Code would pick the option there that creates an API key.

This route depends on Aiko having a role that can create API keys and on the organization allowing new keys.